Design systems, the Claude feature that captures a brand's colors, typography, components, and layout patterns, are in beta on Pro, Max, Team, and Enterprise plans. The default state depends on the plan. Pro, Max, and Team have the feature on from the start. Enterprise has it off until an owner turns on Design systems in Organization settings > Artifacts. That switch is not the one for standalone Claude Design at claude.ai/design, which has its own separate setting.